A DevOps lead assumed that his team's official plugin always runs ahead of whatever engineers install. One session shows it running alongside their plugins instead.

The sec-default README for Claude Code explains when the engine leaves an organization's own plugin in the `user` tier, the tier of a person's plugins. A copy from a remote marketplace (git, GitHub, npm) is there in a session where its copy does not prove against its install record and no list names it, or where managed settings don't declare that marketplace. A plugin that a version list turns on is there too.

For the organization, such a plugin runs among a person's plugins in the chain, not ahead of them. It keeps its tools by one exemption alone: at `tool.register`, the sec-default mod lets it keep its name when its recorded id, `<name>@<marketplace>`, is one that managed `enabledPlugins` turn on.